The Console panel and the Network panel of Chrome DevTools serve different purposes when you debug a Model Context Protocol (MCP) integration in Claude Desktop. The Console panel is for inspecting client-side errors. The Network panel is for inspecting two things, message payloads and connection timing. DevTools is enabled in Claude Desktop by creating `developer_settings.json` with `allowDevTools` set to true.